# How to finish and deliver an earnings preview report

These are the closing steps that the `earnings-preview-single` skill sets for Claude. The skill is part of the partner-built S&P Global plugin in Anthropic's `financial-services` GitHub repository, and it produces a single-company HTML report with an appendix of sources and calculations.

1. **Organize the appendix.** Group the rows under six subheadings: Financials, Valuation, Estimates & Consensus, Transcript Claims, News & Analyst Commentary, and Stock Performance. Set the appendix in a smaller font of 10-11px.

2. **Write complete Kensho rows.** News, analyst ratings and consensus estimates found through Kensho Grounding's `search` tool each need the key finding or excerpt, the query, and the returned URL as a clickable `<a href="[URL]" target="_blank">` link, so readers can reach the original. If the tool gave no URL for a result, write "Source URL not available" and include the query anyway.

3. **Run the completeness check before finalizing.** Scan every number in the report body, then repair four kinds of gap:
   - a number not wrapped in `<a href="#ref-N" class="data-ref">`;
   - an appendix row citing a bare label such as "S&P Capital IQ" with no function call detail;
   - a calculated value whose formula lacks hyperlinked components;
   - a Kensho-sourced claim lacking a source URL.

4. **Save the file.** This begins Phase 8, called Output. Write the complete HTML to the current working directory as `earnings-preview-[TICKER]-YYYY-MM-DD.html`.

5. **Open it in the browser.**

   ```
   open earnings-preview-[TICKER]-YYYY-MM-DD.html
   ```

6. **Report back.** Tell the user that the file has been created and summarize the key findings.